# Four mistaken beliefs about cURL and the Claude Messages API

**"Streaming needs its own endpoint or header."** It needs neither. A call streams when the JSON body includes `"stream": true`. The URL stays `https://api.anthropic.com/v1/messages`, and `Content-Type`, `x-api-key` and `anthropic-version` match a non-streaming call. What changes is the reply, which becomes Server-Sent Events (SSE), a series of named events, in place of one JSON body.

**"Anthropic's cURL examples use one `max_tokens` value throughout."** They use two with `claude-opus-5-6`. Ordinary requests set `"max_tokens": 16000`, and the streaming request sets `"max_tokens": 64000`:

```json
{
  "model": "claude-opus-5-6",
  "max_tokens": 64000,
  "stream": true,
  "messages": [{"role": "user", "content": "Write a haiku"}]
}
```

**"The event that starts a text block contains its text."** A content block is one piece of the reply, and a text block opens empty: `content_block_start` shows `{"type":"text","text":""}`. The words follow in `content_block_delta` events, whose `delta` looks like `{"type":"text_delta","text":"Hello"}`. Those two events and `content_block_stop` each include an `index` field, such as `"index":0`.

**"A quick `grep` is fine for pulling out the answer."** Regex tools such as `grep` and `sed` fail on Claude API responses, since JSON strings can contain any character. A quote, an escape or a multi-line reply, which a haiku invites, breaks the match. For a non-streaming call, capture the JSON with `response=$(curl -s ...)` and extract fields with `jq`.